**How much of the inventory did the stress-test file in run1-toml cover?**

Half of it. In the run1-toml dogfood of Anthropic's `code-migration-kit-with-claude-code`, a migration of the Python library toml 0.10.2 to TypeScript, encoder.py exercised 10 of the 20 inventory rows. Those ten rows included both of the decisions in the UNKNOWN class. The selection note, `examples/run1-toml/selection.md`, counts this coverage as one point in the score rationale for picking encoder.py, a 304-line file, as the stress-test file.